**`cases[].arms.with[].error`**

`cases[].arms.with[].error` is a field on each with-plugin run in the JSON result of Claude Code's `claude plugin eval`. It is either `null` or a description of why the run ended abnormally, such as `timed out after 300s`. A non-null value doesn't always mean the run went ungraded: some of these runs are still graded on what they produced. A run that ended on an API error, however, scores 0 without grading.